Rolling out an MCP server to every Claude Code user in an organization happens through deployed managed settings, not from the command line. Passing `--scope managed` to `claude mcp add` or `claude mcp add-json` produces a "Cannot add MCP server to scope" error, because servers in that scope are read from managed settings alone and these commands can't write to it. The setting where an administrator lists the server is `managedMcpServers`.